**Do I need to register my command in the manifest so Claude Code knows it exists?**

You don't, according to the minimal plugin example in the plugin-structure skill of Anthropic's plugin-dev plugin. The sample hello-world plugin depends on auto-discovery, meaning Claude Code finds the command on its own because it is a markdown file in the plugin's `commands/` directory. The manifest `.claude-plugin/plugin.json` holds only `"name": "hello-world"` and makes no mention of `hello.md`. The sample also has no dependencies of any kind: it uses no scripts, no hooks and no external resources, so the manifest and the command file are all it needs.